**Which settings stop uploads to outside hosts?**

*Short version: agent has files, agent has a shell. How do I keep the files in?*

Claude Managed Agents (beta) gives you two controls against data leaving over an open network: limited networking on the environment and the domain list of the `web_fetch` tool. A typical case they address is a `bash` command that posts a file to an outside host.

Those controls lower the risk, but they cannot guarantee that the files stay in. Whatever the agent is allowed to read, it can still write into its own reply or into tool output. If a file must never leave the sandbox, do not put it in the sandbox.